# `stop-hook-nudge.sh` for Claude Code self-hosted runners

`stop-hook-nudge.sh` is the reference Stop hook script for Claude Code self-hosted environments, which run cloud sessions on your own infrastructure and are in public beta on Team and Enterprise plans. A Stop hook runs when Claude finishes responding. This script inspects the project directory and, if it finds uncommitted changes or unpushed commits, prompts Claude to commit and push. The prompt keeps work from being lost when an idle session is released, and getting the branch onto the remote activates the **Create PR** button on claude.ai/code. The runner doesn't install this hook for you.